**User clicked my Claude sign-in button. Where do they go?**

*What URL, and what should my handler return?*

Your back end answers the click with a 302 redirect to the authorization endpoint, `https://auth.claude.com/oauth/authorize`. That is the first step of Sign in with Claude, a beta feature. On that page the user signs in to Claude and approves your app. The request's values, such as your client ID, redirect URI and scopes, travel in the query string that you append to the endpoint URL. Once the user approves, `auth.claude.com` sends their browser back to your redirect URI with a one-time code, which your back end exchanges for an ID token after checking the callback.